**Q: So here's my puzzle. We're making a Zoom app for smart TVs, customers will use their own accounts, and the TV has no browser. How are people supposed to authorize it?**

Device Authorization is the flow for that case. The `zoom-oauth` skill in the Zoom plugin for Claude (anthropics/knowledge-work-plugins) recommends it for apps built for other users or accounts when the device has no browser, and its two examples are a smart TV and a Meeting SDK device. The app type is General, and the grant type is this string:

```
urn:ietf:params:oauth:grant-type:device_code
```

The industry name is the Device Authorization Grant, from RFC 8628. The skill's decision tree also labels it the Device Flow.